A support engineer's ticket-routing agent on the Claude API gives short final answers, but the bill stays high. Reading the transcripts, she finds long deliberation and several speculative lookups before each simple decision.

The lever for this is effort. It is the control to use when Claude should spend fewer tokens reasoning, which means shorter thinking blocks and fewer exploratory tool calls.

The neighboring options address other problems. Specifying an exact output shape in the prompt shortens the visible response, and hers is already short. Lowering `max_tokens` sets a hard ceiling the model never sees, so a response that reaches it is cut off mid-thought with `stop_reason="max_tokens"`. She adjusts effort instead, then reruns her eval, the test set that measures quality, to confirm that routing still clears her bar.